**`/settings` and the prompt suggestions toggle**

`/settings` was added to Claude Code in version 2.0.71 (December 16, 2025) as an alias for `/config`, meaning it is a second name for the same command. In that release `/config` also gained a toggle for prompt suggestions, which let a user enable or disable them.